**Storing a personal access token for MCP Registry publishing**

A workflow that authenticates to the preview-stage MCP Registry with a GitHub personal access token, instead of the recommended OIDC method, should avoid keeping that token as an ordinary repository secret. Put it in a protected GitHub Environment, for example `environment: mcp-registry-publish`, and limit that environment to the default branch / release tags. The GitHub Actions job's sole permission is `contents: read`. The token is passed to the `mcp-publisher` tool under the secret name `MCP_GITHUB_TOKEN`:

```bash
./mcp-publisher login github --token ${{ secrets.MCP_GITHUB_TOKEN }}
```